**If a schema is valid JSON Schema, Claude's structured outputs must accept all of it. Correct?**

Only partly. Structured outputs on the Claude API do use standard JSON Schema, so there is no new schema language to learn. That support comes with two kinds of boundaries, though: JSON Schema limitations and complexity limits. A schema that is valid under the standard still has to fit within both.

The SDKs treat this differently when they build the schema from a type. Helpers such as `zodOutputFormat()` in TypeScript transform the schema. The Java SDK doesn't transform it. Its local validation rejects constraints that the API doesn't support when you pass a class to `outputConfig()`. String lengths and some nonstandard keywords also go unenforced, so check those values in your code.